Someone who keeps API documentation in the macOS documentation browser called Dash may want to reach that library while working in Claude. The Claude marketplace lists a plugin for this purpose, described as "Search and browse documentation from Dash, the macOS API documentation browser." It gives direct access from Claude to the user's documentation library, and it carries the same name as the app: Dash.